Check which Claude features a customer's workload depends on before retiring their API key, because not all of them can be charged to the customer afterward. Three can't: billable code execution, Claude Managed Agents, and Message Batches. Your organization pays for that usage, and if Anthropic has limited your organization to billing customers, the features aren't usable at all. This is one of the two costs of moving a customer from their key to Linked billing, a beta capability of Claude Platform OAuth.